Whether a Ruby program has claimed responsibility for the conversation depends on both an action and a location. With the Claude API's beta tool runner in the Ruby SDK, the location must be the body of an `each_message` or `each_streaming` block. The action is one of two: reassigning `runner.params[:messages]`, or calling `feed_messages`. When both conditions are met, history is taken over, meaning the runner skips its automatic append of the assistant message and tool results for that iteration. The call below, placed between `next_message` steps instead, is not a takeover.

```ruby
runner.feed_messages({role: "user", content: "Also check Boston."})
```